**I'd like to negotiate with the person who sent the takedown. Can I file a counter-notice at the same time for pressure, and just label my letter a settlement communication?**

The takedown skill in Anthropic's claude-for-legal ip-legal plugin advises against both moves. Negotiating is Option C in its respond mode, engaging the sender directly, and it fits when there is room for a business resolution such as a license, credit, or takedown of a narrower portion. The next step is an outreach letter, and the skill says not to send the counter-notice while discussions are live. Your content stays down during the conversation. On the label, the skill says settlement-communication hygiene matters under FRE 408 or an equivalent rule, and that protection comes from substance and context, not labeling.